Listing email by arrival time hides the message that matters most, so one skill in Anthropic's Small Business plugin has Claude order the owner's action items by consequence and put them ahead of every other group. Each entry states in one line what is being asked and spells out the cost of delay. In the made-up worked example, a license renewal expiring Friday tops the list because missing it stops three active jobs. The group is called "Needs you", and it belongs to the digest of the inbox-manager skill.